The "Resilient Bot Checklist" that ends the Zoom plugin's Meeting SDK Linux scenarios guide (anthropics/knowledge-work-plugins) gives two pieces of advice on errors and diagnostics. A bot should parse the error codes that the SDK returns so that it can adapt its behavior. It should also log everything, for debugging issues that are specific to one SDK version.